An IT support lead, Simone, has two screenshots from coworkers who both failed to continue their laptop sessions on their phones. The wording differs, so she opened two tickets. One reads "Remote Control isn't available for your organization due to its compliance policy", and the other reads "Remote Control is disabled by your organization's policy". Their organization has the HIPAA configuration applied.

Both come from Claude Code's Remote Control, which links a local session to the Claude app or claude.ai/code, and they can describe one situation. Before Claude Code v2.1.267, an organization with the HIPAA configuration saw the "compliance policy" wording for this case. Under that configuration Remote Control is off by default. Running `/status` shows `HIPAA` on the `Organization configuration` line, and an Owner can turn the feature on once the unified HIPAA configuration is applied. Users then restart Claude Code.